Exactly one official Model Context Protocol (MCP) SDK holds Tier 2 in the 2026-07-28 MCP documentation, and it is the one for Java. Of the remaining nine libraries for building MCP servers and clients, seven are Tier 1 and two, PHP and Kotlin, are Tier 3. MCP bases these tier labels on each SDK's feature completeness, its protocol support and its maintenance commitment.